Before merging a large refactor, Sanjay likes to ask Claude Code for its most thorough review, and he wonders whether the higher effort levels run in the background the way the lower ones do. Separately, when he spots odd behavior mid-reply, he wants to report it right then.

Claude Code 2.1.232 changed both. `/code-review` at high, xhigh and max effort began running in a background agent, like the other effort levels. Sanjay's max-effort review is therefore handled by a background agent too.

For reporting, `/feedback` and `/bug` began opening immediately when invoked while Claude is responding. Before that release they waited for the turn to finish. Sanjay can type either command as soon as he sees the problem, even with a response still in progress.